**`event.id` as the deduplication key after a reconnect (Anthropic Ruby SDK)**

`event.id` identifies each Claude Managed Agents (beta) session event, which makes it the value to track when history and live events are combined. The IDs of listed past events go into a `Set`. Each live iteration then opens with two lines: skip a known ID, and record an unknown one.

```ruby
require "set"

stream = client.beta.sessions.events.stream_events(session.id)
seen_event_ids = Set.new
client.beta.sessions.events.list(session.id).auto_paging_each { |past| seen_event_ids << past.id }

stream.each do |event|
  next if seen_event_ids.include?(event.id)
  seen_event_ids << event.id
  # handle the event
end
```